**A session that restarts by itself after an error**

When a Claude Managed Agents (beta) session goes idle on an error and then moves back to `running` unprompted, the agent has begun its turn on the ending notice of a dynamic workflow run. The correct response is to wait for the next idle. Watching for that move is necessary because the earlier idle cannot show whether the agent gave up before or after reading the notice, and so cannot be treated as completion. The stop reason on that earlier idle is `retries_exhausted`.